Six social rows and two email rows on a calendar should yield exactly six Canva designs. A Path column added at Step 2 makes that possible by marking rows Canva (social) or Text-only (no Canva), so Step 6 sends no email row to a Canva endpoint. Captions and two complete plain-text emails (subject, preheader, body) follow at Step 8. At Step 9 six posts are staged, while the emails appear inline for the owner to paste into an email tool. This is the workflow of Anthropic's social-content-engine skill, in the small-business plugin.